Agents who have to join support calls over Zoom, and who may optionally use share and chat controls while on them, have their own pattern among the React Native Meeting SDK scenarios. The partner-built Zoom plugin, published in the anthropics/knowledge-work-plugins repository on GitHub, lists it after the attendee, host operations and kiosk scenarios under the name "Support/field workforce app".